Every year Ingrid refreshes her company's encryption keys as routine maintenance. For the key that protects a Claude project area, her draft plan says to make a new key and point the area at it. That plan won't work.

A Claude API Workspace refers to its customer-managed encryption key (CMEK) configuration through `external_key_id`, a parameter of Create Workspace (`POST /v1/organizations/workspaces`, beta organization API) that requires CMEK to be enabled for the organization. The field is write-once, so after a key is attached it cannot be detached or replaced by another.

To rotate the key material, Ingrid rotates the underlying key in her cloud key management service (KMS). The Workspace's `external_key_id` stays the same, and she removes the step that would have changed it from her plan.